Before letting a containerized Claude Code agent document his startup's web app, Kwame scans the project folder and wonders which files should not go along. He plans a read-only mount, but that still lets the agent read any secrets inside.

For Claude Code and Agent SDK deployments, several common project files should be excluded or sanitized before the directory is mounted. `.env` and `.env.local` can hold API keys, database passwords, and other secrets. `.npmrc` and `.pypirc` can carry tokens for package registries. Files matching `*-service-account.json` are GCP service account keys. Files matching `*.pem` or `*.key` can be private keys.

Kwame finds an `.env.local`, an `.npmrc` with a publishing token, and one `.pem` file. He can remove or scrub them one at a time, copy only the needed source files to a fresh directory and mount that, or apply `.dockerignore`-style filtering.